**Dates later than the run time**

A clock running ahead or wrongly seeded data can leave records with created, modified or transaction dates later than the moment a skill runs. Such data is to be distrusted rather than treated as fresh, and reported as a critical freshness finding that gives the system's name and its latest future timestamp, with no age or "as of" attached. Future due dates and promised dates are excluded, since they are commitments. Claude for Manufacturing, Anthropic's plugin, lays this out in "Absent is not zero, and stale is not current."